**When Claude asks before saving to a design system**

Whether Claude asks permission to save changes to a user's design system in Claude Desktop on third-party (3P), 20.10192.0 or later, depends on where the request is made and when the design system was added.

- If it was added before version 20.10192.0, every save brings a prompt, even in a chat.
- Otherwise, a chat saves with no prompt.
- In **Manual** mode, the task's first save brings a prompt.

Repeated prompts in **Manual** mode come with 20.24353.0 or later, where later saves need approval as well. Choosing **Allow for this task** stops them.